**Web search worked by itself, but the text editor never edits anything**

*New to the Claude API. I enabled both tools the same way in Go. Searches just happen, yet my files stay unchanged. Did I misconfigure the editor?*

The declarations can be fine and still behave that way, because these tools run in different places. Anthropic defines all four of the following, but execution is split:

- **Server-executed:** web search and code execution. The server runs them.
- **Client-executed:** bash and text editor. The response carries a `tool_use` block, which is the request to run the tool, and your application handles it locally.

For the text editor, your Go program has to read the `tool_use` block, carry out the operation itself, and return the outcome in a `tool_result` block, built with `anthropic.NewToolResultBlock(id, content, isError)`. Bash needs the same handling.